Where the API version travels in a Claude token counting call (a beta operation that counts a Message's tokens without creating it) depends on the platform. On Amazon Bedrock, Claude Platform on AWS, Microsoft Foundry and the Anthropic managed Google Cloud endpoint, the curl request includes a header:

```bash
-H 'anthropic-version: 2026-10-21'
```

A request ported to the Google managed Google Cloud endpoint, `count-tokens:rawPredict`, moves that value into the JSON payload and spells the name with an underscore: `"anthropic_version": "2026-10-21"`.